Claude Academy's AI Fluency for K-12 Educators course sets a condition for a personal set of AI values: it works only when it reflects how the educator actually works. Generic best practices do not meet that condition. For this reason the course has each educator build a first draft of their AI value document that is grounded in their own context.